Two people at a video-editing app company need the security review page in claude.ai for different reasons. An operations engineer records sign-offs and sometimes withdraws one. A finance manager only wants to look. The administrator wants neither of them able to shut the page down.

The **Security posture** row on a custom role's **Admin permissions** tab has a setting for each case, where that row is present.

* **Can manage** lets a member see the Security posture page, attest, and clear attestations. It does not let the member turn the page off and on.
* **Can view** lets a member see the page and nothing more: no attesting, clearing, or turning it off and on.

The engineer gets a custom role with **Can manage**, and the finance manager gets one with **Can view**. Both need the role type **Custom** on the Members page.